A Zoom Video SDK product that spans Android, iOS, macOS, and Unity can fail unevenly. Wrapper and native features may not match, and Unity is singled out for this risk. Event names may shift from one SDK version to another. A change to token claims may break a single platform and no others. Permissions and regressions may also differ with each operating system release. The Zoom plugin for Claude asks teams to plan for these four failure modes ahead of time in its guide "Native Video SDK Multi-Platform Delivery".